**Where did the tryAGI C# client for Claude go?**

*We have a legacy tool written against the community tryAGI SDK, and nobody has time to port it this quarter. The csproj references `Anthropic`. How do we stay on that client?*

Change the package reference to `tryAGI.Anthropic`. The community-built tryAGI SDK used to be published on NuGet under the name `Anthropic`, in versions 3.X and below, and it has since moved to its own package, `tryAGI.Anthropic`. The plain `Anthropic` name now belongs to the official Anthropic C# SDK, starting with version 10. A project that keeps the old name and moves to version 10 or later gets the official SDK and no longer the tryAGI client that your tool was written for.